**Q: So with the faster SharePoint and OneDrive saving, Claude bypasses the connector and the app uploads the file by some other route, right?**

No, the route is unchanged. According to Anthropic's Claude changelog, "Saves still go through the connector's write tools." The connector is what Claude uses to save to SharePoint and OneDrive, and its write tools continue to carry out each save. What differs is where the file's contents come from: the Claude app can now hand them over, so Claude doesn't need to type out the whole file. That shortens the time a save takes while leaving the connector's write tools in their existing role.